A university researcher who helps newcomers to the Model Context Protocol (MCP) has two things in mind. She wants a written guide on how experienced contributors can mentor new ones, and she wants project leadership to hear that many newcomers feel lost.

The MCP Governance Working Group handles both, with different levels of authority. Onboarding and mentorship culture and practice docs are adopted autonomously by working group consensus, so the group's own agreement is enough for her guide.

Her concern travels through the group's voice channel. She can raise it in the `#governance-wg` Discord channel or at the monthly working session, and the group surfaces community concerns to Core Maintainers by consensus. That role is advisory and non-binding: the concern can reach Core Maintainers, but the group's input does not oblige them to act on it.